**Q: I'm new to this. What do Dust's "Deep Research" agents do, and is there a downside to them?**

Deep Research agents are a long-running kind of workflow on Dust, the AI agent platform. Orchestrated by Claude, they coordinate sub-agents, meaning other agents to which parts of the work are delegated, across data warehouses, the web and a company's internal sources. A run lasts ten minutes or more and ends in a single synthesized report. Anthropic's case study says that workflows this complex weren't practical before agents gained more autonomy. The trade-off was cost-related: the longer runtime increased token consumption, which led Dust to optimize its prompt caching.